Keeping `@opentelemetry/sdk-trace-node` in a TypeScript application that traces the Anthropic SDK limits which OTLP HTTP exporter versions can be imported. That package doesn't allow the newer `@opentelemetry/api` that the exporter needs from 0.300.0 onward, and the mismatch surfaces at import as "Named export 'SeverityNumber' not found". Pinning to an earlier release clears the error. The package to pin is `@opentelemetry/exporter-trace-otlp-http`:

```bash
npm install @opentelemetry/exporter-trace-otlp-http@"<0.300"
```